There is no waiting period once risk detection is enabled in self-hosted Claude Managed Agents. A first check runs at once, sending recent session content to your inference provider in calls that are billed to you. Decide which agents to exclude beforehand. In the console, the path is **Risk detection**, then **Turn on risk detection**, then clearing the checkbox of each agent to skip. The button that starts that first check is **Turn on for all agents**.